The output of `extract_form_field_info.py`, a script in the anthropics/skills pdf skill, adds type-specific properties to three kinds of fillable field. A checkbox has `checked_value` and `unchecked_value`. A radio group has a `radio_options` list whose options each carry a `value` and a `rect` for that option's button. A multiple choice field has a `choice_options` list whose options each carry a `value` and display `text`. The radio group's list has this shape:

```
"radio_options": [
  {
    "value": (set the field to this value to select this radio option),
    "rect": (bounding box for the radio button for this option)
  },
  // Other radio options
]
```